**The rejection tells you what size to send**

"Scale the image to at most 1456x819" in a Claude API response is an instruction you can follow directly: resize the image to those dimensions and resend. The figure preserves your aspect ratio and is the largest that all models named on the request accept. The same message also gives the dimensions you submitted, such as 1920x1080. It arrives as a 400 `invalid_request_error` from the Messages API, triggered by an image block whose `transformations` field sets `"oversized_image": "error"`.